**Why a Claude refusal came back with nothing to redeem**

A refused request that had no cache reads is the most frequent reason for a refusal whose token is `null` in the fallback credit beta. A different symptom, no token field at all, points to the original request: it needs to carry the beta `fallback-credit-2026-07-01`. In either case the retry on the fallback model goes out with no token. The value in question is the fallback credit token, which credits cached input on a retry after a refusal.